A Claude API organization with customer-owned storage and no encryption key can still get email when a bucket fails or recovers. Anthropic usually sends it based on role, to members allowed to manage encryption keys; `admin` is one such role. Automated delivery to a URL has a further requirement: organization webhooks, a beta feature, must be turned on before you can receive `external_storage.failed` and `external_storage.recovered`.